# Grafana Datasource Types Compared

In the Grafana HTTP API, a datasource's `type` shapes both how it is created and how it is queried. This comparison follows the endpoint reference in the grafana-api skill of Anthropic's claude-tag-plugins repository.

Creation goes through `POST /api/datasources`. The body differs by `type`, and it includes `type`, `name`, `url`, `access`, `jsonData` and `secureJsonData`, where `access` is either `proxy` or `direct`. The connection of an existing datasource is tested with `GET /api/datasources/uid/{uid}/health`.

Queries go through `POST /api/ds/query`, and each entry in its `queries` array adds fields specific to the datasource:

| Type | Query text | Other fields |
|---|---|---|
| `prometheus` | `expr` (PromQL) | `instant: true` for a point in time, `range: true` for a range |
| `loki` | `expr` (LogQL) | `queryType` (`range` or `instant`), `maxLines` |
| `influxdb` | `query` (InfluxQL) or `rawQuery` | Flux uses `query` with `queryType: "flux"` |
| `elasticsearch` | `query` (Lucene) | `bucketAggs`, `metrics`, `timeField` |
| `postgres`, `mysql`, `mssql` | `rawSql` | `format` (`table` or `time_series`) |
| `tempo` | `query` (TraceQL) | `queryType` |
| `graphite` | `target` | none listed |
| `cloudwatch` | none listed | `namespace`, `metricName`, `dimensions`, `statistic`, `region`, `queryMode` |

Prometheus and Loki share the field name `expr` but select instant or range queries differently: Prometheus uses the booleans `instant` and `range`, while Loki uses a `queryType` value. The field `query` appears for InfluxDB, Elasticsearch and Tempo, holding InfluxQL or Flux, Lucene, and TraceQL respectively. The three SQL databases share a single shape.